**`startup()` signature and parameters (TypeScript Agent SDK)**

`startup()` pre-warms the Claude Code subprocess and takes one optional object with two optional fields.

```typescript
function startup(params?: {
  options?: Options;
  initializeTimeoutMs?: number;
}): Promise<WarmQuery>;
```

`options` is the same configuration object that `query()` accepts. `initializeTimeoutMs` is the maximum time, in milliseconds, to wait for subprocess initialization, and it defaults to `60000`. If initialization doesn't complete in time, the promise rejects with a timeout error. On SDK v0.3.304 or later, leaving the field unset also grants extra time to slow SessionStart and Setup command hooks.